Suspect parts may have reached a customer even though nobody has verified it. A nonconformance report (NCR) in that position holds a conditional notification draft, which goes only if parts turn out to have shipped, plus a named shipment check that settles the question. Both items are passed along in later work, and no pack meant for the customer may present the escape as ruled out. The trigger is `escape_possible` being true, and the skill that responds is `root-cause-capa`, per the NCR contract of the claude-for-manufacturing plugin in anthropics/claude-plugins-official.